For the MCP server behind a Discord bot to connect to Claude Code, the session has to be launched with the channel flag, `--channels`. That means leaving the current session and relaunching from the shell:

```sh
claude --channels plugin:discord@claude-plugins-official
```

The relaunch comes after installation, which is done with a Claude Code command typed within a session: `/plugin install discord@claude-plugins-official`. Both commands refer to Anthropic's Discord plugin.